**Deleting a per-user override is always the conservative move, right? Worst case, the person lands on some stricter default.**

The worst case runs the other way. When you call `DELETE /v1/organizations/spend_limits/{spend_limit_id}` in the Spend Limits API, the Claude Enterprise member loses the cap set for them individually and falls back to what they inherit: a group, seat-tier or organization default. If no default exists at any of those levels, the member is unlimited, so the delete can leave them with no cap at all. Those defaults are configured in claude.ai Organization settings, and `GET /v1/organizations/spend_limits/effective` shows the limit that applies to a member, with a null `amount` meaning unlimited. The delete itself requires an Enterprise Admin API key with `write:spend_limits`.